**Decision guide: getting source material into a cited Claude API request**

A museum's research assistant draws on several kinds of material and wants Claude's answers to point back to them through the citations feature of the Messages API. The right route depends on where the material comes from and how it will be reused.

| Situation | Route |
| --- | --- |
| A retrieval-augmented generation (RAG) pipeline fetches passages for each question | Search results feature |
| The same exhibition catalogue PDF is needed in request after request | Files API |
| An inventory list must be cited one item at a time | Custom content document |

**Retrieved passages.** The search results feature accepts the output of a RAG pipeline as first-class content blocks, and citation support is already part of those blocks.

**Repeated documents.** Upload the catalogue a single time with the Files API. Later requests refer to it by the ID that the upload returned:

```json
{
  "type": "document",
  "source": { "type": "file", "file_id": "<id returned by the upload>" },
  "title": "Exhibition Catalogue",
  "citations": { "enabled": true }
}
```

A scanned PDF with no extractable text cannot be cited, whichever way it is supplied.

**Exact citable units.** In a custom content document, the developer supplies a list of text blocks. Every block counts as one chunk, Claude can cite nothing smaller than a chunk, and the API applies no chunking of its own.

**Mixed documents.** Document types can be combined. A single response may cite a plain text document at `document_index` 0 with a `char_location`, a PDF at `document_index` 1 with a `page_location`, and a custom content document at `document_index` 2 with a `content_block_location`. The `document_index` and `document_title` fields identify which document each citation refers to.